**One of my MCP tools returns a chart image. When I save the MCP Inspector CLI's output I get JSON, not something I can open. How do I get an actual PNG?**

Combine `--output` with `--output-format raw`:

```bash
mcp-inspector --cli <server> --method tools/call --tool-name render_chart \
  --output chart.png --output-format raw
```

In raw mode the MCP Inspector CLI writes the decoded bytes of a single image, audio or blob block, which makes the saved file viewable. For a result with text blocks, it writes their text. You were getting JSON because `--output-format json` is the default.

Raw output is limited to two methods, `tools/call` and `resources/read`; no other method has a raw form. `<server>` in the command is your server selection.